Marisol administers her company's Anthropic organization. A colleague has sent her an identifier, `fdrl_01SDCCSbTxrXDpWc1phhtcfK`, with the note "this is what lets the deploy pipeline in," and she wants to see exactly how that one entry is configured.

The identifier names a federation rule, an authorization rule that binds an external OIDC identity to Anthropic. The Claude API's beta Get Federation Rule endpoint retrieves one such rule by its ID:

```
GET /v1/organizations/federation_rules/{federation_rule_id}
```

She puts the `fdrl_...` value in place of `{federation_rule_id}` and sends the request to `https://api.anthropic.com`. The credential needs care. This endpoint requires an OAuth access token carrying the `org:admin` scope, and Admin API keys are not accepted. Marisol can obtain a suitable token by running `ant auth login --scope org:admin`, or she can get one through a workload identity federation rule.